A paralegal is putting together a one-page cheat sheet for the privacy team and needs the complete list of what their new plugin can be asked to do, along with how to call each item.

Claude for Legal's `privacy-legal` plugin has eight skills, and each has a command made of the prefix `/privacy-legal:` and the skill's name:

```
/privacy-legal:cold-start-interview
/privacy-legal:use-case-triage [activity]
/privacy-legal:dpa-review [file]
/privacy-legal:dsar-response
/privacy-legal:pia-generation [feature]
/privacy-legal:reg-gap-analysis [regulation]
/privacy-legal:policy-monitor
/privacy-legal:matter-workspace
```

They cover setup, triage of a new activity, review of a data processing agreement (DPA), responses to data subject access requests (DSARs), privacy impact assessments (PIAs), comparison with a new regulation, policy drift, and matter workspaces. Her sheet should note that `matter-workspace` is for multi-client private practice only.